**Retiring or replacing the key behind a Claude for Government audit feed**

A key that feeds audit events to a SIEM will not lapse on its own, so ending or replacing it means revoking or rotating it. That is done on the page where the key was originally made, and the procedure is identical whether the key covers one organization or the whole tenant. Copy any new key when it appears, because it is displayed a single time. These rules apply to both kinds of Claude for Government Compliance API key.